**Q: Brand Voice plugin settings: which file does discovery read?**

It reads `.claude/brand-voice.local.md`. The `/brand-voice:discover-brand` command, part of Tribe AI's Brand Voice plugin for Claude Cowork, tells Claude to check that file as the first step of the discover-brand skill's workflow. The settings it looks for there include the company name, the enabled platforms and the search depth. This file is separate from `.claude/brand-voice-guidelines.md`, which is where generated brand guidelines are saved in the working folder, and only after the user explicitly approves.